**Q: If my unattended agent has something like Claude Code's auto mode, can I drop human approval altogether?**

No. Anthropic's "Building always-on agents" guide states that user review is still necessary for the most important decisions. Auto mode in Claude Code uses classifiers to review higher-risk actions and block the ones they identify as dangerous, so Claude can find a safer approach. The guide presents it as Anthropic's earlier answer to a version of the problem always-on agents face, which is working without constant user input. For actions that need the user's approval or clarification, the guide describes deferred tool calls, which hold a call until the user answers.